**Silent failures from out-of-order Zoom Video SDK calls**

Silent failures are what result when calls to the Zoom Video SDK for Web happen in the wrong order, according to the Zoom plugin for Claude. The correct order runs from `createClient()` to `init`, then `join`, then `getMediaStream()`, and finally `startVideo()` or `startAudio()`:

```javascript
import ZoomVideo from '@zoom/videosdk';

const client = ZoomVideo.createClient();
await client.init('en-US', 'Global', { patchJsMedia: true });
await client.join(topic, signature, userName, password);

const stream = client.getMediaStream();
await stream.startVideo();
await stream.startAudio();
```

These five steps form what the plugin calls the SDK lifecycle, which it describes as strict.